**Missing early console errors in browser use**

*Console log from Claude's browser tool is missing errors from initial page load. Why?*

Check when your automation attached to that tab. In the browser use tool (`browser_toolset_20260801`), the member tools `read_console` and `read_network` return console and network entries from the browser automation that your own application runs. Anthropic doesn't run the browser, so these two members are bounded by your setup in two ways. First, they report only what your automation is able to capture. Second, their coverage begins at the moment the automation attached to the tab. Errors logged or requests sent before that moment won't be in the results, which would explain a gap at page load if attachment came later.